**Q: No seed docs. What gets priority in ai-governance-legal setup?**

Two things. When a user has no seed documents (such as an AI policy or vendor agreements) to share, the `cold-start-interview` skill in Anthropic's ai-governance-legal plugin has Claude say that the first items to nail down are use case red lines and vendor positions. Red lines are the AI use cases that are an automatic no, and they matter so that the triage skill works correctly. Vendor positions matter so that the next agreement that comes in can be reviewed. Claude offers to build both from scratch "in the next 20 minutes" if the user wants.